**`system_prompt` and `systemPrompt` in the Claude Agent SDK**

`system_prompt` is the Python Claude Agent SDK option that gives Claude a custom system prompt, and `systemPrompt` is its TypeScript name. It is set on the same options object as the pre-approved tools and the permission mode. This Python example assigns the agent a role and a style rule:

```python
options = ClaudeAgentOptions(
    allowed_tools=["Read", "Glob"],
    permission_mode="acceptEdits",
    system_prompt="You are a senior Python developer. Always follow PEP 8 style guidelines.",
)
```

The task itself is passed separately, as the `prompt` argument of `query`.